# Administrator's upgrade checklist for Claude Code 2.1.321

Claude Code 2.1.321, released November 9, 2026, contained four changes to organization-managed configuration. Review each one before rolling the version out.

- [ ] **Count the MCP servers a layered gateway will serve.** In the Claude apps gateway, `policy_mode: layered` was changed so that managed MCP servers add up over every matching policy, including a policy with `match: {}`. A gateway that was already in layered mode serves more MCP servers after the upgrade.

- [ ] **Move endpoint overrides onto the upstream.** An upstream is a provider behind the gateway. Bedrock, Vertex and Foundry upstreams started ignoring the `ANTHROPIC_*_BASE_URL` variables in the gateway's environment. Where another endpoint is wanted, set `base_url` on the upstream itself.

- [ ] **Look for marketplace name clashes.** The managed setting `extraKnownMarketplaces` declares plugin marketplaces. After this release, a declared name can't be added from another source, an entry that came from elsewhere is hidden, and plugins that the declared marketplace lists are reinstalled from it. When such a take-over replaces an undeclared source, saved data is set aside for `cleanupPeriodDays`, while options and secrets stay set aside until this command is run:

```bash
claude plugin restore-set-aside
```

- [ ] **Reread the Claude in Chrome policy.** Some apps that run Claude Code provide Claude in Chrome browser tools themselves, the Claude desktop app's Code tab being one example. Those tools were changed to follow the organization's Claude in Chrome policy, so that policy reaches the Code tab too.